The apply-settings prompt in Claude Desktop is a small window that asks the user to allow settings from an address. If it appears at every launch on Claude for Government, have the user check the Gateway base URL and select **Allow** only if that URL is on your agency's Claude for Government host. To stop the prompt across your fleet, deliver the bootstrap address machine-wide. The bootstrap address is the value that points an install at Claude for Government instead of claude.ai.